**`role` on a chat message**

`role` is a field on every object in the `chat_messages` array returned by the Compliance API's Get chat messages endpoint (`GET /v1/compliance/apps/chats/{claude_chat_id}/messages`). It identifies the message's sender and takes one of two values, `"user"` or `"assistant"`. A message with the text "Can you help me draft requirements for our new dashboard feature?" carries `"role": "user"`, and the reply that follows it carries `"role": "assistant"`.